**Building for the next model: Ramp's approach to agents**

In an Office Hours conversation with Boris Cherny, the creator of Claude Code at Anthropic, Ramp CTO Rahul Sengottuvelu said Ramp had put agents into pretty much every part of its business, above all the engineering lifecycle. His list ran from coming up with ideas and finding bugs, through being notified of problems in logs and systems, to writing code, reviewing it and sometimes checking how it does in production after deployment. Ramp had also looked at the work through a security lens, trying to find bugs and other issues.

Sengottuvelu traced this to a lesson about harnesses, the scaffolding a team builds around a model so that it can do work. Ramp kept removing that scaffolding, he said, because the model had outgrown the harness. The team concluded that it should build for the next model or the one after it, and learned to step back and wait out shortcomings. He added two qualifications: Ramp is not perfect at this, and the product still has to work today or there would be no business.

When the harness or the model falls short, Sengottuvelu said, Ramp tries to give the model more tools, more context and more agency. The goal is to treat an agent almost like a coworker, one who can be asked to figure out an exception that keeps appearing or an issue a customer is complaining about. Holding that goal, he said, shows Ramp which systems and what level of access the model needs.

Staff Software Engineer Austin Ray called the strategy a "velocity bet." In his view, what a team installs to make agents work really well now turns into technical debt quickly, so aiming further ahead carries the team further on the same resources.